List Workspace Members, a beta organization endpoint of the Claude API, can be called from a shell with curl. The command below reads the Workspace ID from `$WORKSPACE_ID`, sets the optional `anthropic-version` header, and sends the API key from `$ANTHROPIC_API_KEY` as a Bearer token in the `Authorization` header.

```bash
curl https://api.anthropic.com/v1/organizations/workspaces/$WORKSPACE_ID/members \
    -H 'anthropic-version: 2026-10-21' \
    -H "Authorization: Bearer $ANTHROPIC_API_KEY"
```